An analyst at a film distributor asks Claude to sort opening-weekend tweets into positive and negative. Reading through the batch, she stops at one: "Yeah, sure, that was the best movie I've seen since 'Plan 9 from Outer Space'". The phrase "best movie" looks positive on the surface, yet the tweet is sarcastic and negative, because Plan 9 from Outer Space is famously terrible.

Sarcasm is a corner case in sentiment classification, an input that the plain instruction "positive or negative" does not spell out. One-shot or multi-shot prompting addresses it: she adds sample input/output pairs to the prompt that show Claude exactly how to respond.

```
Here is a example input with an ideal response
<sample_input>
Yeah, sure, that was the best movie I've seen since 'Plan 9 from Outer Space'
</sample_input>
<ideal_output>
Negative
</ideal_output>
```